**Message content validation in MCP Sampling**

Message content validation is a shared duty in Sampling, the Model Context Protocol (MCP) feature by which servers request model generations via clients. Both parties, client and server, SHOULD validate message content. A sampling message carries a `role` of `"user"` or `"assistant"` and a `content` field holding one content block or an array of blocks, whose types are text, image, audio, tool use and tool result. Sampling is deprecated as of protocol version `2026-07-28`.